To test what a cosmetics store's agent does with a cart that already holds items, a junior developer scripts four warm-up messages in which the shopper browses and adds products. Only the fifth message is the one he cares about.

The `commerce-evals` skill in the commerce-builder plugin (anthropics/commerce-agents) handles setup differently. Preconditions go in injected `state`, which the runner loads into the session state and the memory store before the turn:

```json
"state": {"seen_products": ["..."], "cart": [...], "memory": [...], "staged_changes": [...]},
"turns": ["<the customer's or operator's message>"]
```

Those keys hold the products already seen, the cart, the memory facts, and the staged queue. `turns` is one message unless the behavior under test is carrying state across turns, and earlier turns are used for nothing else. He moves the cart contents into `state` and keeps only the fifth message.